One customer at a time replaced several simultaneous chats as the working pattern for human support agents at Lyft. Anthropic's case study reports that those agents now say a real career path at the company is visible to them, and it reads this as a shift away from the burnout that often characterizes support teams. The change followed Lyft's adoption of Claude to power its AI support assistant.